Q: Searched the Anthropic Java jar for a class with "Strict" in the name for tools and came up empty. Is strict tool use beta-only, or named something odd?

A: Neither. Strict tool use in the Claude API Java SDK is a non-beta feature, and the types you work with are `Tool` and its nested `Tool.InputSchema`. Because it is non-beta, you call `client.messages()` and take your imports from `com.anthropic.models.messages`, including that package's `MessageCreateParams`. The `BetaTool*` types in `com.anthropic.models.beta.messages` belong to the beta endpoint and aren't the ones this feature calls for. If you need the member names on `Tool`, running `javap` against the `anthropic-java-core` jar lists them.